**Pieces per hour, material burden and other awkward fields**

Suppose an ERP stores a routing standard as pieces per hour and it has to be mapped as time per piece. The conversion is written out as an explicit transform, with the original figure retained next to the new one. Rate-based standards like this are on a short list of items that call for review and may not be discarded or squeezed into a poor fit. Also listed are units, cost elements such as material burden, and lower-level assembly costs rolled into a parent. The list comes from Step 9 of `custom-connector`, a skill in Anthropic's Claude for Manufacturing plugin.